**Two loops in `merchant_agent_runtime`: the standard loop and the loop for models before 5.5**

The merchant agent's Messages API runtime in Anthropic's `commerce-agents` repository runs a different turn loop when the model is older than 5.5. `docs/deployment.md` compares the two under "Earlier models". In both, `messages` is the conversation list that the host application passes to `stream_turn`.

| | Standard loop | Model before 5.5 |
|---|---|---|
| Turn context | Appended to `messages` as a system message (store context, memory facts, clock) | Sent as a second system block |
| End of the turn | The reply's text is the last round, after the components and the chips | The turn ends on its chips (`round_closes_turn` in `commerce_common/turn.py`) |
| Stored list | Appended in place with nothing earlier edited; the host stores it as is | A long list is compacted; when `turn_complete` has a nonzero `results_cleared`, the host stores the whole list again |

The loop for models before 5.5 also includes forced grounding reads and the staging reminder.

In the standard loop, `messages` ends with the operator's message when the turn starts, and the context message is followed by the turn's assistant messages and tool results. The runtime bounds a turn's tool use: once `max_tool_iterations` rounds have passed, the last round runs without tools.

Compaction of the list is distinct from `clear_tool_results_above_tokens`. When that option is set, each turn-loop call asks the API to clear old tool results from its own copy of a long conversation, through server-side context editing. The host's stored list stays untouched, and the analysis delegate's short conversation never carries the request.